**The first bit of my agent's output goes missing now and then. My Java code calls `send(...)` on the Managed Agents session and opens the stream on the next line. Any idea?**

That order is the likely cause. A Managed Agents event stream delivers only what happens after it opens, so events produced between your `send` and your `streamStreaming` call never arrive on it. Swap the two: open the stream, then post the user message from inside the try block.

```java
import com.anthropic.models.beta.sessions.events.BetaManagedAgentsUserMessageEventParams;
import com.anthropic.models.beta.sessions.events.EventSendParams;

try (var stream = client.beta().sessions().events().streamStreaming(session.id())) {
    client.beta().sessions().events().send(session.id(), EventSendParams.builder()
        .addEvent(BetaManagedAgentsUserMessageEventParams.builder()
            .addTextContent("List the failing tests")
            .build())
        .build());

    // read events from stream here
}
```

With this order in the Anthropic Java SDK, the stream is already listening when the agent begins on your message.